**Upgrade note: how ultracode behaves across Claude Code versions**

Ultracode, the Claude Code setting under which Claude orchestrates dynamic workflows for substantive tasks, changed at two versions.

**Before v2.1.203.** The `--effort` flag didn't recognize the value. Running `claude --effort ultracode` printed `Unknown --effort value 'ultracode'`, and the session began at the default effort.

**From v2.1.203.** `ultracode` is valid for `--effort` and for the Agent SDK's `effortLevel` value, including in an `applyFlagSettings()` request. Either route does two things: it switches ultracode on and it sets effort to `xhigh`.

**Before v2.1.284.** Ultracode was bound to `xhigh`. Turning it on raised or moved the session to `xhigh` effort, choosing a different level turned it off, and an effort cap below `xhigh` removed it altogether.

**From v2.1.284.** Effort level and ultracode can be changed separately. Switching ultracode on or off through `/effort` or the `ultracode` setting doesn't touch the level, and selecting a level in the `/effort` slider or the `/model` picker doesn't touch ultracode. Where the `CLAUDE_CODE_EFFORT_LEVEL` environment variable or an effort cap determines the session's level, ultracode remains on at that level.

Two controls also require v2.1.284. One is `/effort ultracode off`, the counterpart to `/effort ultracode`, which enables ultracode for the current session. The other is the **Ultracode** toggle in the `/effort` slider, flipped with `Tab` and applied with `Enter`.

As an illustration, a session at `medium` on v2.1.284 or later stays at `medium` after `/effort ultracode`. The same command on an older version that had ultracode set the session to `xhigh`.